**Where mod toasts appear in Claude Code's classic renderer, and how they get replaced**

Look to the right under the prompt, not for a box at the top right: the classic renderer in Claude Code shows a mod's toast there as one line led by the mod's name. A later toast from that mod can take the place of one on display or one waiting. The debug log (`claude --debug`) gives the older toast a line ending `gave way, cut short` if it was visible, or `gave way, unseen` if it never showed. Two messages that both need reading belong in a single toast.